**`CLAUDE_CODE_DISABLE_1M_CONTEXT`**

`CLAUDE_CODE_DISABLE_1M_CONTEXT` is an environment variable that keeps Claude Code on a 200K context window. On Amazon Bedrock it matters for the models that run with the 1M token window by default: Fable models, Sonnet 5 and later, Opus 4.7 and later, and Haiku 5.5 on the Invoke API. Set the value to `1`, as in Bash or Zsh:

```bash
export CLAUDE_CODE_DISABLE_1M_CONTEXT=1
```